A turn in Claude Code can end because the mid-session Fable usage-credits consent prompt got no answer in time. This differs from the handling of other timed dialogs, such as one forwarded to a Remote Control or SDK host, which Claude Code cancels before carrying on with the no-action default. Both outcomes come from one deadline, set by the `dialogExpiry` key. That deadline reaches the Fable prompt only in some sessions and only on Claude Code v2.1.236 or later.